**The check run's message about skipped include lines**

The skipped-includes message in a Code Review check run (Claude Code) counts skill lines in the root `REVIEW.md` that break one of four rules: `SKILL.md` is a regular file with no symbolic links, it is 30,000 bytes or less, there are at most eight skill lines, and the line is outside code fences and unclosed blocks. A `.claude/skills/<folder>/SKILL.md` path that matches no file is skipped and counted too, unlike an unmatched file name at the repository root. The message appears only when `REVIEW.md` is applied from a protected branch.